**Q: In my Agent Skill, `references/` holds a Markdown file with a code block that runs a script. Since the file sits one folder down, should the path climb up a level? Or is an absolute path safer?**

Neither. An Agent Skill references its bundled files with relative paths from the skill directory root. The agent resolves those paths automatically, so absolute paths are not needed.

That convention also covers support files like `references/*.md`. Script execution paths in their code blocks are relative to the skill directory root, not to the folder holding the support file, because the agent runs commands from the root. The command therefore looks the same in a reference file as in `SKILL.md`:

```bash
python3 scripts/process.py --input results.json
```